**Removing a Claude API user profile from the command line**

Deleting a user profile from a shell takes two values: an API key and the profile's `uprof_` ID. With those stored in `ANTHROPIC_API_KEY` and `USER_PROFILE_ID`, and once that ID is no longer being sent, this command removes the profile:

```bash
curl https://api.anthropic.com/v1/user_profiles/$USER_PROFILE_ID \
    -X DELETE \
    -H 'anthropic-version: 2026-10-21' \
    -H "Authorization: Bearer $ANTHROPIC_API_KEY"
```

The operation that it invokes is the Claude API's Delete User Profile endpoint.